A junior developer inherits a museum tour-guide chatbot whose visitor conversations get condensed halfway through the day. She finds the string `compact-2026-09-04` attached to some requests and wonders whether it is leftover clutter she can delete.

It should stay. The string is a beta header, which is how Claude Platform gives access to experimental features and new model capabilities before they become part of the standard API. This one enables on-demand compaction, a beta feature on select models such as Claude Opus 5.5. With it, the application sends a Messages API request containing `"compaction": {"type": "summarize"}` and gets back a signed `compaction` block that summarizes the conversation and replaces the older messages.

The header belongs in two places: on the request that asks for the summary, and on every subsequent request whose `messages` carry the signed block.